**Users connect their calendar partway through a chat, and only then should Claude get the scheduling tools. Is that a job for tool search?**

It suits mid-conversation tool changes better. Your application knows the moment the calendar became available, so it should declare the change itself by appending a `{"role": "system", ...}` message with a `tool_addition` block. The same mechanism, with `tool_removal`, handles a mode switch or a capability you want to revoke. The feature is in beta under `inline-tools-2026-09-15` or `mid-conversation-tool-changes-2026-07-01`, and it works on models such as Claude Opus 5.6 and Claude Sonnet 5.6 but not on Claude Sonnet 5. The tool search tool answers a different need: discovery, where Claude finds what it requires in a large library on its own.